**Lecture notes: how much Claude thinks versus how much of it you see**

Three Claude API settings are easy to confuse, and each answers a different question.

*Does Claude think in thinking blocks?* The `thinking` field decides that.

*How much work goes into the response?* Effort, set at `output_config.effort`, decides that for the whole response. When a feature is too slow or too expensive, lower effort, since that shrinks everything, thinking included. When Claude should think more frequently or more deeply, raise effort as the first step, and then steer thinking through the prompt.

*What text do the thinking blocks hold?* That is `thinking.display`, which changes neither what Claude generates nor what you are billed. Its default depends on the model:

- `"summarized"` (summary text): Claude Opus 4.6, Sonnet 4.6, Opus 4.5 and Haiku 4.5.
- `"omitted"` (empty blocks): Claude Opus 4.7, 4.8, 5, 5.5 and 5.6; Sonnet 5, 5.5 and 5.6; Haiku 5.5; Fable 5, 5.1 and 5.2; Mythos 5, 5.1, 5.2 and Mythos Preview.

An empty thinking block from Claude Opus 5.5 therefore says nothing about how hard the model worked. The block stays empty until the request sets another `display` value.

This request fragment asks Claude Opus 4.6 for high effort while keeping thinking text out of the response, overriding that model's `"summarized"` default:

```json
{
  "model": "claude-opus-4-6",
  "thinking": {"type": "adaptive", "display": "omitted"},
  "output_config": {"effort": "high"}
}
```

The opposite case, summaries from a model that omits them by default:

```json
{
  "model": "claude-fable-5-2",
  "thinking": {"type": "adaptive", "display": "summarized"}
}
```